On her whiteboard, a TypeScript developer at a weather-balloon company has sketched a small service. It would watch for new agent sessions, grab one, execute whatever commands the agent asks for on the company's launch-site computers, and repeat. She estimates a week to build it.

That component already exists for Claude Managed Agents. When the agent's tool calls run in self-hosted sandboxes, meaning sandboxes on your own infrastructure, a prebuilt self-hosted worker claims sessions from the self-hosted environment and runs their tool calls.

Prebuilt workers come in four places: the `ant` CLI, the Python SDK, the TypeScript SDK and the Go SDK. She can take the worker from the TypeScript SDK and stay in the language her team writes, or run the one in the `ant` CLI. Claude itself keeps running on Anthropic's side in this setup.